**Q: How do I keep older Claude data readable when swapping in a new policy on our AWS KMS key?**

If the key already protects data as a customer-managed encryption key (CMEK), add this statement to the replacement policy so Anthropic can still decrypt that data:

```json
{
  "Sid": "AllowAnthropicCMEKDecryptExistingData",
  "Effect": "Allow",
  "Principal": {
    "AWS": "arn:aws:iam::915198916910:role/anthropic-cmek-client-us"
  },
  "Action": "kms:Decrypt",
  "Resource": "*",
  "Condition": {
    "StringEquals": {
      "kms:EncryptionContext:anthropic:compartment_uuid": ["<COMPARTMENT_UUID>"]
    }
  }
}
```

Fill the condition with the compartment ID of every workspace the key is attached to now and every workspace it was attached to in the past. A list of current workspaces alone is incomplete.